A scheduler finds the same job listed twice in the production data, once for 200 pieces and once for 240, and elsewhere sees one system counting about ten times more of an item than another. Picking the likelier number would be quick. The "absent is not zero" guidance in Anthropic's Claude for Manufacturing plugin treats both conflicts as findings to report. A duplicate key, meaning one identifier on more than one record, is never resolved silently: when the same production work order appears twice with different quantities, the skill surfaces both entries. Two counts that disagree by an order of magnitude are "a finding, not a rounding error," because one of them is measuring something else. In that case the skill is told to say which count it used and why.